**HTTP methods supported in Claude Tag Bundle Domains?**

There are seven. In the beta Claude API, `BetaClaudeTagBundleDomainMethod` is the type that represents an HTTP method for a Bundle Domain, which is a rule allowing or blocking requests to hosts on a Claude Tag Bundle. Its possible values are:

- `"GET"`
- `"HEAD"`
- `"POST"`
- `"PUT"`
- `"PATCH"`
- `"DELETE"`
- `"OPTIONS"`

Only three of them, `GET`, `HEAD` and `OPTIONS`, are covered by default when a Bundle Domain allows a named host.